# Anatomy of a Claude Code mod

A mod is a Claude Code plugin directory whose code attaches hooks to events. Three files are mandatory, one is needed only under certain conditions, and test files are optional.

```
my-mod/
  .claude-plugin/plugin.json
  hooks/hooks.json
  hooks/register.js
  types/index.d.ts
```

**The manifest.** `.claude-plugin/plugin.json` is the ordinary plugin manifest. Being a mod adds no required fields to it.

**The hooks file.** `hooks/hooks.json` names the code to load. Its `modules` key is an array containing a single path, and that path is resolved relative to `hooks.json` itself. Settings hooks can share the file under the `hooks` key.

```json
{
  "modules": ["./register.js"]
}
```

**The hooks module.** This is the mod's entry point, `hooks/register.js` in the layout above. It must be an ES module, and its extension may be `.js`, `.mjs`, `.cjs`, `.jsx`, `.ts`, `.mts`, `.cts`, or `.tsx`. It exports `register(on, options)`. The `on` function attaches hooks to events, and `options` carries the values of the `userConfig` fields declared in the manifest, with defaults already filled in.

**The types file.** A mod needs this file when it uses `$.state` or adds a namespace to the mods API, the set of methods reached through `$`. The file declares the mod's `PluginState` values and any added namespace. Its location is `types/index.d.ts` unless the manifest's `types` field names a different path. Omitting `types` from the manifest works only on Claude Code v2.1.299 or later.

**Tests.** Files with names ending in `.test.ts` or `.test.tsx` are optional, and the `claude plugin test` command runs them.